**Q: If traffic through an MCP tunnel is encrypted end to end, what's left for me to get wrong?**

Configuration and operations. The architecture behind MCP tunnels on Claude Platform (research preview) gives you three strong defaults: outbound-only connectivity, end-to-end encryption, and IP validation. The overall security of your tunnel stack also rests on how you set it up and run it.

Choices that remain yours include how wide `upstream.allowed_ips` is, whether every upstream MCP server requires OAuth, whether SSO is enabled for your organization, and what the proxy and cloudflared can reach on the network. Ongoing work is yours too: rotating the server certificate and tunnel token, pinning and updating images, watching logs, and protecting private keys and tokens at rest.